Reviewing a week of logs, a taxi dispatcher's developer counts several `relay disconnected, reconnecting` lines in the service that lets Claude look up fleet availability. No driver coordinator reported a problem, yet he is drafting an incident report.

No incident is needed. In the tunnel client's log for an MCP tunnel in Claude Enterprise, `relay` is the name for Anthropic's tunnel endpoints. Anthropic can close a connection at any time, for example during its own deployments. The client reconnects by itself, and new requests use another open connection.

Investigate when the `attempt` value keeps rising, all connections stay down for more than 1 minute, or a pod stops being Ready. Then run the client's `doctor` command and fix the failing check. On Helm, replace `<pod>` with a pod that isn't Ready:

```bash
kubectl -n mcp-tunnel exec <pod> -c tunnel-client -- \
  /tunnel-client doctor --config /etc/tunnel-client/config/tunnel-client-config.yaml
```